**Trying Managed Agents on an Azure cluster before real work starts**

A trial run should come first when self-hosted Claude Managed Agents goes onto Azure Kubernetes Service (AKS): test the chart on that cluster before giving agents real tasks. The trial needs the upstream Agent Sandbox controller with its extensions, a network plugin that enforces NetworkPolicy, and a Pod Sandboxing node pool. Give the pool's nodes the taint `cma.anthropic.com/sandbox-node=true:NoSchedule` and the label `cma.anthropic.com/sandbox-node=true`. Then record in `cma-values.yaml` whether the engine is `cilium`, `calico`, or `azure`, using `aks.networkPolicy`, and set `platform` to `aks`.